**Our system prompt template gets updated every deploy. Do live conversations pick up the new version, or is that a problem?**

It is a problem on Claude API models with preserved thinking, such as Claude Fable 5.2. Each `thinking` block has a `signature` recording the conversation that produced it, including the top-level `system` prompt. When a later request carries different `system` text, that reasoning is dropped or the request fails.

Render the system prompt once, when the conversation starts, and save the resulting bytes alongside the conversation. Every later request in that conversation sends the saved bytes, even if the template would render something different today. This applies after process restarts, deploys, template updates and client version changes. New conversations can use the new template, while existing ones keep replaying what they stored.